**Taking `wait` out of `tools`: cleanup and cost**

Removal of the wait tool from `tools` is the final, conditional step of converting async calls to ordinary calls in the Claude Messages API; do it when the fix says so. Every `tool_addition` or `tool_removal` block that refers to the tool goes too, while earlier wait calls and their results can remain in `messages`. This step invalidates the prompt cache from the start. The other conversion edits invalidate it from the first edited message on. With thinking blocks in responses, either can fail the prefix check.